**Four ways to trigger Claude Code away from the terminal**

Claude Code has several features for working when you aren't at your terminal, and they differ in what starts the work, where Claude runs, and what setup they need.

*You steer from another device.* With Remote Control, you start or drive a session from claude.ai/code or the Claude mobile app while Claude runs on your machine through the CLI, Desktop, or VS Code. Setup is running `claude remote-control` or `/remote-control`. The feature needs a Pro, Max, Ultra, Team, or Enterprise plan, with an Owner enabling it on the last two, and it suits steering work already in progress.

*An outside event arrives.* Channels push events into Claude from a chat app like Telegram or Discord, or from a server of your own. Claude runs on your machine in the CLI. You either install a channel plugin or build one. Reacting to CI failures or chat messages is the typical use.

*You pick a remote machine.* SSH sessions begin in the **Code** tab of Claude Desktop once you have added an SSH connection. Claude runs on a machine you can log in to with `ssh`, a dev box or cloud VM for instance. They fit code that lives on a remote machine, as well as tasks that can keep running after you close your laptop.

*A schedule comes due.* Scheduled tasks fire at a frequency you pick and run on the CLI, Desktop, or cloud. Recurring automation, such as a daily review, is their purpose.